A managing director preparing a client meeting doesn't want a single forecast on the company profile; she wants the client to see weaker and stronger outcomes beside the central one. The fsi-strip-profile skill, from the investment-banking plugin in Anthropic's anthropics/financial-services repository, has an instruction for this. For projections, it tells Claude to use Bear/Base/Bull case scenarios, meaning a downside, a central and an upside case, laid out in structured tables.

The format follows the skill's broader rule on financial data, which must appear as native tables or charts from PptxGenJS, the JavaScript library it uses to create slides, and never as plain text prose or HTML tables. The three cases therefore go into a table made with `slide.addTable()` rather than into a paragraph describing them.